**An allowlist for a photo book service's deploy check**

A photo book company routes layout jobs to different Claude models by difficulty, and every job depends on packaged layout instructions. The developer wants the build to fail whenever someone configures an Opus, Sonnet or Haiku model that can't use them.

Those packages are Agent Skills, reusable bundles of instructions and resources, and the check can compare against the supported model IDs in these three families:

- **Opus:** `claude-opus-5-6`, `claude-opus-5-5`, `claude-opus-5`, `claude-opus-4-8`, `claude-opus-4-7`, `claude-opus-4-6`, `claude-opus-4-5-20251101`
- **Sonnet:** `claude-sonnet-5-6`, `claude-sonnet-5-5`, `claude-sonnet-5`, `claude-sonnet-4-6`
- **Haiku:** `claude-haiku-5-5`, `claude-haiku-4-5-20251001`

That makes thirteen IDs. Two of them, `claude-opus-4-5-20251101` and `claude-haiku-4-5-20251001`, end in a date suffix that an exact string comparison has to include. Several Fable and Mythos models support Agent Skills as well, so the allowlist needs more entries if the router ever reaches those families.